Lena wrote a guard against model changes and now worries that colleagues can sidestep it through a keyboard shortcut or a settings screen. If the guard is a Claude Code PreModelSwitch hook (available in v2.1.251 or later, and run before a requested model switch is applied), those routes are covered. Claude Code runs it for:

* `/model <name>` and the picker that `/model` opens
* the model picker reached with `Option+P` or `Alt+P`
* the Model setting in `/config`
* turning on fast mode, when doing so changes the session's model
* a `set_model` request from an Agent SDK host or Remote Control
* a model change inside an `apply_flag_settings` request from either of those clients

Lena therefore needs one hook, not a separate check per entry point. Switches that Claude Code performs by itself, such as an automatic model fallback, are outside this list.